# Kickoff memo: readiness for automated project tagging

To the engineers joining the cost-reporting work: this memo covers what has to be true before our systems can label claude.ai projects through the Admin API. Those labels are project tags. Each one is a tag key with a value, such as `cost_code` set to `CC-4410`, and reports group Claude Enterprise usage and cost by them.

**Confirm that we qualify.** Access to the Admin API for project tags is limited to eligible Claude Enterprise organizations, so being on Claude Enterprise doesn't settle the question. The Claude Help Center article "Track spend by cost code with project tags" is the place to check: https://support.claude.com/en/articles/18251257-track-spend-by-cost-code-with-project-tags

**Budget no time for activation.** An eligible organization already has access. Nobody needs to look for a setting to flip. An organization owner does still have to create each tag key on the tags page in claude.ai, which is a separate prerequisite.

**Record the beta status.** The API is in beta, and its beta header is `ce-project-tags-2026-10-09`. In the Python SDK, the calls sit under `client.beta`, for example `client.beta.organization.apps.projects.tags.retrieve`.

**Build one integration, not two.** claude.ai has two kinds of project:

- A classic project bundles chats, and its ID starts with `claude_proj_`.
- A project in the new projects experience is one ongoing conversation in which Claude coordinates related work, and its ID starts with `chan_`.

The same project tag endpoints serve both, and a `chan_` ID goes wherever a `claude_proj_` ID would. Some projects are excluded, however. Those protected with trusted devices are one example, and requests for them come back with a `404` error, so full coverage of every project shouldn't appear in our estimates.